**Token spend and lost flexibility**

Higher token spend is a possible cost of linking Claude Code skills so that each calls the next, and Delba de Oliveira advises testing such loops before any broad deployment. A second cost is flexibility, given up in exchange for automation. If the steps stand apart enough that you occasionally want just one of them, her July 22, 2026 article says you can leave them unlinked. Both cautions concern chained verification loops.